The Golden Hour theme in the theme-factory skill, found in Anthropic's anthropics/skills repository, specifies its typography with two entries. Headers are set in FreeSans Bold, and body text is set in FreeSans. The theme therefore uses FreeSans for both kinds of text, with the Bold form named for headers.